**A slow "recent conversations" sidebar**

The sidebar in Wen's chat app took seconds to load once users had hundreds of past sessions. His custom `SessionStore`, the adapter that holds transcripts for the Claude Agent SDK for Python, was fetching each full transcript just to build the list.

Version 0.1.65 added two pieces for O(1)-per-session list views: the optional protocol method `SessionStore.list_session_summaries()` and the `fold_session_summary()` helper. They benefit stores that maintain append-time summary sidecars, meaning summary records kept beside the transcript and updated as entries are appended. Such stores could then serve `list_sessions_from_store()` without loading full transcripts, reducing round-trips from N to 1 for N sessions.

The method is optional, so Wen has to add it himself. He maintains a sidecar with `fold_session_summary()` when appending and implements `list_session_summaries()` on his store.